**Planning a next move from past campaign results**

To decide what to do next, a marketer can look back at earlier campaigns and at what customers have been doing. A connector in the Claude marketplace is described in its listing as supporting that review, and as letting users go on to "build and revise the work directly in your account." The account in question is an ActiveCampaign account, and the connector is named ActiveCampaign.